# Briefing: The Ethics Framework Behind Claude for Law School Clinics

**Subject.** Claude for Law School Clinics is the `legal-clinic` plugin in Anthropic's claude-for-legal GitHub repository, built for students and supervising professors.

**Framework.** The plugin operates within ABA Formal Opinion 512 (2024). As the plugin's README summarizes the opinion, lawyers may use generative AI, but they must ensure competence in the technology, maintain confidentiality, supervise outputs, communicate with clients about AI use where appropriate, and verify before relying.

**How the design responds.** The README states that each output, from any skill, comes with four built-in safeguards. A label marks the work as AI-assisted and in need of student analysis and attorney review. Confidence indicators, written `[UNCERTAIN: ...]`, replace guessing where the skill is genuinely unsure. Verification prompts point to particular items to fact-check. Ethical reminders are calibrated to the task at hand. Their purpose is to support clinical education's division of labor: "the student does the thinking, the plugin does the heavy lifting around it."

**Research outputs.** The `/research-start` command supplies leads and frameworks, which the student then verifies and develops. It explicitly does not present legal citations as authoritative. In the README's account this serves two ends. It is an ethical safeguard, and it is a pedagogical feature, because students continue to learn research and judgment while beginning from a better position.

**Caution for reviewers.** Flags deserve more trust than their absence. When a statement carries no flag, the skill is confident, and that is all it means. Students and attorneys still verify, since the README says Opinion 512 requires verification whether or not a flag appears.